**Colour convention in xlsx-author**

xlsx-author, the skill in Anthropic's financial-services repository that the earnings-reviewer plugin uses for headless Excel files, assigns one of three colours according to what a cell holds. Blue marks a hardcoded input, black marks a formula, and green marks a link to another sheet or file. The skill lists this under conventions that mirror the `audit-xls` skill. Its sample script applies the blue with `Font(color="0000FF")`.